`AuthInfo` is the record of a verified access token in the Model Context Protocol (MCP) TypeScript SDK v2, and it is delivered to server code in two places. The server factory receives it as the `authInfo` property of its argument to `createMcpHandler`. Tool handlers read it from their context object as `ctx.http?.authInfo`, a value that is undefined when the server runs on stdio.

```typescript
createMcpHandler(({ authInfo }) => ...)  // in the factory
ctx.http?.authInfo                       // in a tool handler
```